The supervisor is the Claude Code process that stops and restarts the background sessions shown in agent view (research preview). Version 2.1.208 changed how it behaves around updates. A process whose own binary was replaced by an update became able to start the supervisor anyway, from the installed `claude` launcher or the newest version on disk, instead of failing until Claude Code was restarted. The release also ensured that a supervisor running an older version never restarts an idle session started by a newer version onto its own older binary.